Claude API beta headers unlock experimental features and new model capabilities that have not yet become part of the standard API. Webhooks in Claude Managed Agents are an example. The feature, which notifies an endpoint of major state changes, is in beta on every model, so it lists a beta header as required: `managed-agents-2026-04-01`.